**Q: If we hook BigQuery up to Claude Tag, whose login does Claude use? Does it act as whoever mentions it?**

Claude uses its own credential, not the login of the person asking. The BigQuery connector for Claude Tag authenticates with a Google Cloud (GCP) service-account key that an admin uploads, so a query runs as that service account whichever member asked for it. After the connector is added, Claude can run read-only queries against your BigQuery datasets in any channel where the connector is on. The datasets it can read depend on the roles granted to the service account in Google Cloud.